**When Legal Brain Agent answers a legal question in Claude, will I be able to see where the answer came from?**

According to its Claude marketplace listing, yes: all outputs from Legal Brain Agent (「LegalBrain エージェント」) include citations. The English text says, "All outputs include citations and are grounded in highly reliable sources, delivering substantiated answers that are practical for real-world legal work." The Japanese text makes the same point, saying that every output states its sources and that the answers have a basis that can be used in practice as they are. These statements about reliability and practical use are the listing's own claims for the agent, which Bengo4.com developed and which searches material such as statutes, case law, books and guidelines.